**Getting faster output from Claude Fable 5.2**

Some users want the performance of Claude Fable 5.2 but also want its output to arrive sooner. Anthropic offers them a speedup of as much as 2.5 times on the model's output, a number that marks the maximum gain. The option that provides it is called Fast mode, and it has been available for Fable 5.2 since Anthropic's announcement of November 9, 2026.